**Thinking block invalidation**

Thinking block invalidation happens on Claude models with preserved thinking when an application alters what came earlier in a Claude API conversation. Thinking blocks are the parts of an assistant turn that hold Claude's reasoning. Three changes trigger invalidation:

- editing an earlier message
- rebuilding the system prompt or the tools
- summarizing earlier turns in place

Any one of them invalidates every thinking block that comes later in the history, and the request can get a 400 error. Mid-conversation system messages and server-side context management are the features to use instead of these edits.